A wholesale bakery's order calculator has a box labelled "Working" beneath each total. With Claude Opus 5.6 the totals arrive, but the box stays blank, and the C# developer suspects a parsing bug.

The blank comes from the display default. On Fable 5/5.1/5.2, Mythos 5/5.1/5.2, Opus 4.7+ and Sonnet 5+, thinking display defaults to omitted, which leaves the thinking text empty. Readable text is an opt-in, requested in the Anthropic C# SDK by setting `Display.Summarized` on `ThinkingConfigAdaptive`, the class for adaptive thinking, where Claude decides when and how much to think:

```csharp
using Anthropic.Models.Messages;

var response = await client.Messages.Create(new MessageCreateParams
{
    Model = "claude-opus-5-6",
    MaxTokens = 16000,
    Thinking = new ThinkingConfigAdaptive { Display = Display.Summarized },
    Messages = [new UserMessageParam { Content = "Solve: 27 * 453" }],
});
```

Here `client` is an `AnthropicClient`. The box is filled from the `Thinking` property of each `ThinkingBlock` in `response.Content`.